An address like `http://10.0.12.7:9000` has the shape that a Claude Enterprise MCP tunnel expects for an internal server: scheme, host, and port, with nothing after the port. Switching such an address to `https://` adds a requirement, which is either `include_system_cas` or a mounted `ca_file` from the proxy settings. The address is paired with a name such as `search`, written only in lowercase letters, digits, and hyphens. That pair is a route, and the tunnel stack requires at least one.